**`client.beta().vaults().create` in the Anthropic Java SDK**

`client.beta().vaults().create(...)` makes a new vault, the Claude Managed Agents object that holds credentials for MCP servers. The method belongs to the SDK's beta namespace and accepts a `VaultCreateParams`, whose builder sets a label through `displayName`. It returns the vault, and `vault.id()` gives an identifier with the prefix `vlt_`.

```java
import com.anthropic.models.beta.vaults.VaultCreateParams;

var vault = client.beta().vaults().create(VaultCreateParams.builder()
    .displayName("Alice")
    .build());
System.out.println(vault.id()); // "vlt_01ABC..."
```